Farah, a site reliability engineer, saved a background scene for her project yesterday. This morning a fresh Claude Code desktop session opens without it, and the session she runs on a remote server never had it.

Both cases are known limits of Anthropic's Theme examples plugin. In a new session, and after `/clear`, no theme shows until a message is sent. For the fresh session, Farah only needs to send her first message. In a reopened archived session, too, no theme shows at first.

The remote case has a different cause. A session that runs elsewhere, such as over SSH or in WSL, shares no saved theme with the sessions on the local machine. The theme Farah saved on her laptop therefore does not carry over to her SSH session, and a theme saved there is not shared back.